The Google OAuth client for the Claude Office add-in's Vertex AI path is created in the Google Cloud console, because no `gcloud` command exists for it. The admin opens `https://console.cloud.google.com/apis/credentials?project=<PROJECT_ID>`, chooses Create Credentials → OAuth client ID, and sets application type Web application, name `Claude for Office` and authorized redirect URI `https://pivot.claude.ai/auth/callback`. After clicking Create, the admin copies the Client ID and Client Secret. The `claude-for-msft-365-install` setup wizard also has the Vertex API enabled from the command line:

```bash
gcloud services enable aiplatform.googleapis.com --project=<PROJECT_ID>
```